**Why an effort sweep is a controlled experiment**

On Claude models that expose an effort parameter, `output_config.effort` scales how deeply the model thinks and how far it goes with tool calls. An effort sweep on the Claude API measures what each level costs and achieves. The same sample requests are replayed at every level, and pass rate and mean cost are compared across the resulting cells. The comparison means something only if effort is the sole variable, so one model serves every cell and the requests match byte for byte apart from `output_config.effort`.

The prompt cache is a hidden second variable, because cache reads change what the input side of a request costs. Two habits hold it steady. The first gives every level its own session, since altering top-level effort partway through a session invalidates the cache and skews the numbers. The second runs the whole sample at one level, always in the same order, before any request is sent at the next level, which makes cache reads comparable from cell to cell.

These habits do not always equalize the cache. When the cache meters still show a material gap between settings, the input costs cannot be compared fairly. The report states the gap, and the conclusion leans on output-side cost.

Chance is the last variable. With one run per setting, a gap of one or two tasks in pass rate, or a few cents in mean cost, falls inside the noise. Repeat trials resolve it. They are needed only for the settings still in contention, and they are proposed together with their price.